The vendor-ai-review skill in Anthropic's ai-governance-legal plugin (anthropics/claude-for-legal) describes four forms in which a vendor's AI terms arrive. A standalone AI agreement or AI addendum is the most structured. Universal terms of service can have AI provisions embedded in them, often buried. An acceptable use policy is a third form. The fourth is a combination of a master agreement, a DPA (covering data protection obligations) and an AI addendum, which the skill calls common for serious enterprise AI vendors.